`ant auth login --profile admin --scope org:admin` signs an organization admin in at a terminal and makes `admin` the active profile. With that login, the Anthropic Terraform provider can create Claude API organization resources such as workspaces, service accounts, federation issuers and federation rules. The `admin` profile stays active afterward, and this command switches back:

```bash
ant profile activate default
```